**Q: A partner team says "we're on Microsoft Foundry." Is that enough for me to tell them which Claude models accept system messages inserted between turns?**

Not yet, so ask who hosts their deployment. For mid-conversation system messages (`role: "system"` entries appended to `messages` in the Messages API), Microsoft Foundry (hosted on Anthropic) supports 13 models, while Microsoft Foundry (hosted on Azure) supports six: Claude Opus 5.5, Claude Opus 5, Claude Opus 4.8, Claude Sonnet 5.6, Claude Sonnet 5.5 and Claude Haiku 5.5. Those six appear under both hosting options. The seven listed only for Anthropic hosting are Claude Opus 5.6, Claude Fable 5.2, Claude Fable 5.1, Claude Fable 5, Claude Mythos 5.2, Claude Mythos 5.1 and Claude Mythos 5.